**Q: I can't open a pull request on the MCP specification repo. Does that mean I can't author a SEP, or that someone else gets the credit?**

A: Neither. If you can't open pull requests on the Model Context Protocol specification repository, one of the working group's leads or the SEP's sponsor opens the pull request for you and names you as the author. This is the route for authors who are not members of the `modelcontextprotocol` GitHub organization.

Numbering works as usual: a Specification Enhancement Proposal (SEP) takes its number from its pull request, whoever opened it. If the lead's pull request is #1850, your file is renamed to `seps/1850-<slug>.md`.